**Q: I'd guess tres-settings-management comes with a fixed list of TRES setting names that Claude is told to work from. True?**

It's the opposite. The tres-settings-management skill in the TRES Finance plugin for Claude Code tells Claude not to rely on hardcoded field lists. Claude is directed to the TRES MCP `introspect` tool, which discovers the available fields and their types dynamically from the schema.

The skill names two situations in which Claude should introspect first. One is when a user asks "what can I configure?" The other is when a field name or enum value needs verifying. A call such as this one lists all writable organization settings with descriptions:

```
introspect("setOrganizationSettings")
```